**`this session isn't eligible` and `Auto mode can't check actions in this session`**

These are two of the messages that Claude Code can show to developers who use auto mode through an LLM gateway, the service that forwards Claude Code's requests to an upstream provider. For the gateway operator, either message is a signal to check whether auto mode's server-side checks are reaching those sessions. The checks rely on a `safeguards` request field and a `safeguard_results` response field passing through the gateway, and the **Auto mode server** row in `/status` shows their state for a session.